**Telling clients what they can watch**

Kwame built a Model Context Protocol (MCP) server for a warehouse system. He keeps a wiki page describing what clients may watch, such as low stock or a delayed shipment, and which filters each takes. Integrators keep working from outdated copies.

The MCP Events extension (SEP-3415, created 2026-10-05, for protocol revision `2026-07-28` and later) moves that catalogue into the protocol. A server lists its event types through `events/list`, and each event type describes four things:

- a name
- an `inputSchema` for the arguments a client passes when subscribing
- a `payloadSchema` for what gets delivered
- the delivery modes it supports, out of poll, push and webhook

Kwame can define a low-stock event type whose `inputSchema` takes a warehouse. A client calls `events/list` and learns how to subscribe and what to expect.